**Team ID `Q6L2SF6YDW` and signing identifier `com.anthropic.claude-code`**

The Team ID `Q6L2SF6YDW` and the signing identifier `com.anthropic.claude-code` are the two values with which Claude Code is signed on macOS. They apply to the Claude Code CLI and equally to the binary bundled in the VS Code extension. When endpoint security software blocks Claude Code on a Mac, these are the values to put in the allowlist rule. The Team ID is not exclusive to Claude Code: other Anthropic apps, Claude Desktop among them, use it too.